When a developer leaves a pharmacy-inventory startup, her former teammate wonders what happens to the credential that her Claude Code sessions used. He opens the Claude Console intending to create one shared key for the remaining team, and finds that the Claude Code workspace won't let him.

Keys in the Claude Code workspace, which Anthropic creates automatically when a member first signs in with a Claude Console account, are personal. Claude Code mints a per-user API key there at sign-in, and keys cannot be created in that workspace manually from the Console. Each teammate simply signs in and receives their own.

The departed developer's key is tied to her membership. A Claude Code key stops working once its owner is removed from the workspace or from the organization. A workspace key differs in this respect: removing a person does not stop it in the same way.